**"Only fe80:: addresses end in an interface"**

An egress test on a self-hosted Claude Code runner can exit with status 2 and print this, with the offending address in place of `$a`:

```text
Set NODE: fix $a. Only fe80:: addresses end in an interface, such as %eth0, and it must exist here
```

Three mistakes cause it: an `fe80::` address with no suffix, a suffix on some other address, or an interface that is absent where the test runs. Write such an address like `fe80::1%eth0`, using the pod's or container's interface. The value to fix is `NODE` in `egress-check.sh`, the egress check script for the self-hosted Agent Proxy (public beta).